The Microsoft 365 connector gives Claude Cowork access to the places where a stakeholder's data question shows up. With it, Cowork can pull the question from Teams or from email, and it can write the answer back as a reply. Like other Cowork connectors, it is set up under Customize → Connectors, and the user controls permissions and access.